**`POST /webhooks` in the Asana REST API**

`POST /webhooks` creates an Asana webhook. Its `data` body holds `resource` (the gid, or string identifier, of the object to watch), `target` (your HTTPS URL) and optional `filters`. Asana responds by sending a handshake `POST` to the target with an `X-Hook-Secret` header, and the target confirms by echoing that header back with status `200`. Deliveries after that carry `X-Hook-Signature`, an HMAC-SHA256 of the body. These details appear in the asana-api skill of Anthropic's claude-tag-plugins repository.